**What goes in each saved tool entry**

Fatima stores a snapshot of her calendar MCP (Model Context Protocol) server's tools to reuse in later requests. Her script tidies the snapshot by renaming `list_events` to `calendar_list_events` and trimming the schemas.

Both edits are wrong for the Claude beta Messages API. The snapshot belongs in the pinned `tools` array of an `mcp_toolset`, which replaces asking the server for its tools, and each entry (`BetaMCPToolParam`) has three fields:

- `name` is the tool's name as the server lists it, not prefixed with the server name, and at least 1 character long.
- `input_schema` is the schema as the server lists it, verbatim.
- `description` is optional and holds the server's own description.

```json
{
  "name": "list_events",
  "description": "List calendar events",
  "input_schema": {"type": "object"}
}
```

Fatima removes the clean-up step and copies entries from an earlier response's `mcp_tool_listing` block.